In her first week as systems administrator at a nonprofit, Mei inherits the workforce platform. She wants to confirm which organization the account belongs to, read an extra field her predecessor added to staff records, and find out whether a credential can be issued for a worker.

The nonprofit uses Deel, and the Deel plugin for Claude includes organization, people and access tools that match her list:

```
get_current_organization
get_custom_field_from_people_by_id
create_worker_access_token
```

`get_current_organization` retrieves the current organization. `get_custom_field_from_people_by_id` retrieves a custom field from people data by ID, and `create_worker_access_token` creates an access token for a worker. These are available because the plugin connects Claude to the user's Deel account. Mei selects "Add to Claude" on Deel's listing in the Claude marketplace, which says that people data can be queried in natural language.